"Approve plan" and "Make changes" are the two buttons offered in "Manually approve" mode in the classic Claude in Chrome side panel. Claude first creates a plan from the user's prompt, specifying which websites it is allowed to access and the approach it will follow. Clicking "Approve plan" lets Claude start. Clicking "Make changes" rejects the current proposal, after which the user prompts Claude again with whatever needs to be different.